`slack_channel_set_up_settings_conflict`, a `409` error from a Slack channel setup request in the Claude Tag API (beta, Claude Enterprise only), comes with one of three messages:

```text
the settings changed while this request ran; read them again and retry
```

```text
the place was removed while this request ran; read it again and retry
```

```text
the channel changed while this request ran
```

In these messages, "place" means a channel or workspace. All three report that another change overlapped the request.